Bull, base and bear scenarios each contribute a revenue compound annual growth rate (CAGR) and a terminal margin to the valuation in Anthropic's initiating-coverage skill. Alongside them come the current balance sheet figures (total debt, cash and equivalents, net debt defined as debt minus cash, diluted shares outstanding) and the 2025E-2029E projections of revenue, EBITDA, EBIT, tax rate, D&A, CapEx and change in net working capital. All are drawn from the Task 2 financial model in "Step 1: Extract Data from Financial Model", the opening step of Task 3 in the anthropics/financial-services equity-research plugin.